# Worked example: a trainer brings the workshop home

Maya, a teacher, has reached the end of AI Fluency for pK-12 Train the Trainer on Claude Academy and wants to run the workshop for colleagues at her school.

**She starts as a learner.** Before she downloads the learner workbook for anyone else, Maya tries it herself, which is how trainers are told to begin. She goes through the warm-up reflection, the core 4D activities, the delegation matrix, and the closing commitment. Those four parts are what make the workshop something that her colleagues will do.

**She adapts the kit.** The Train the Trainer materials are intended to go back to the trainer's own building and to be adjusted for the trainer's room. Maya plans the session around the colleagues who will attend, and she prepares to guide them through the 4D Framework in her own voice.

**She answers a participant's question.** When the workbook goes out, a colleague asks where his answers will end up. Maya tells him that each learner's responses stay on that learner's own device.

**She continues her own learning.** After the workshop, Maya wants to keep developing her own practice as well as training others. She goes back to AI Fluency for pK-12 Educators, which trainers can revisit at any time for that purpose.